Relevant coding standards get loaded in two ways when the Qodo plugin is installed in Claude Code. During code generation and refactoring, the plugin's rule-fetching skill triggers on its own. Ahead of a coding task, the user can also load the standards directly by running the `qodo-get-rules` skill as a command:

```
/qodo-get-rules
```